SEP-2106 (Model Context Protocol, created 2026-01-06, Final) considered requiring tools to wrap array output in an object such as `{ "items": [...] }` and rejected the idea. It gave four reasons: a wrapper adds unnecessary complexity to responses, it conflicts with common API design patterns, it prevents direct schema validation of the actual response structure, and JSON Schema already handles array validation.